# Page, template, canvas, or file: choosing an output in Claude Code

On Pro, Max, Ultra, Team, and Enterprise plans, Claude Code can publish artifacts, which are live pages hosted on claude.ai. It can also start from the artifact templates on your claude.ai account. Pick by what happens to the output next.

| What you need | What to ask for |
|---|---|
| To make a decision visually and return it to Claude | An artifact with an export control |
| A document that other people will read and edit | The Claude Docs template |
| A visual design | The Claude Design template |
| A mockup of a UI, screen flow, landing page, or poster rather than a built page | `/design` with a brief (Claude Code v2.1.265 or later) |
| A file | The format by name, such as `.csv` |

**Decisions that come back.** An export control turns your interaction with the page into text for the terminal. A triage board, for instance, can hold open issues as draggable cards under Now, Next, Later, and Cut, with a "Copy as prompt" button that yields the final order.

**Templates.** Accounts can include more than Design and Docs, such as Sheets, Whiteboards, or Data. Ask Claude to list the artifact templates available to you to learn what your session has. Either name a template or describe the result: "make a shared task spreadsheet" is enough. Claude selects the matching template, fills it from your request and the session's existing material, and returns a link.

Team and Enterprise organizations must have the template turned on, Enterprise custom roles must include it, and Docs and Sheets need the Claude Docs connector.